**Decision guide: `browser` or `broker` sign-in for Claude Desktop on 3P**

From version 2.7032.0, `inferenceIdpAuthFlow` decides whether identity-provider sign-in runs in the system browser or through the OS Microsoft Entra broker. The provider's details live in the `inferenceIdpOidc` object.

**Is the provider Microsoft Entra ID?** If not, use `browser`. The broker needs Entra ID, an `issuer` of `https://login.microsoftonline.com/{tenant-id}/v2.0`, and its redirect URIs added to the Entra ID application registration.

**Which operating system?** The broker relies on Web Account Manager on Windows and Company Portal on macOS. On Linux it does not work.

**Do Conditional Access device or token-protection policies apply?** The broker can satisfy them.

**Should a missing or faulty broker end the sign-in?** If not, enable the boolean `browserFallback`, which continues in the system browser. Register both flows' redirect URIs and keep `resource` unset. The app stores any refresh token returned after a fallback, and a device-checking Conditional Access policy may refuse the browser attempt.

**Does the browser redirect need a fixed port?** Entra ID takes any loopback port, so leave `redirectPort` unset and the app picks a free one each time. A provider that insists on an exact match, such as Okta, needs the port set and `http://127.0.0.1:<port>/callback` registered. `redirectHost` accepts `127.0.0.1` or `localhost`. Choose `localhost` only when the registered URI is `http://localhost:<port>/callback`.

**Is `resource` needed?** It states the access-token audience of the gateway or proxy, as an https URL or an AD FS relying-party identifier. Set it only when `bearerTokenType` is `access_token` and the provider supports RFC 8707. Entra ID deployments leave it unset. Any later change forces users to sign in again.